**Is a plugin's server reference enough?**

A developer whose Claude plugin already points at their own remote MCP server might assume that submitting the plugin bundle to Anthropic's directory covers the server too. The server should still be submitted on its own. Doing so gives the organization a separate listing, a dashboard, and the option to pair it with the plugin. In the developer portal at claude.ai/directory/manage, that separate submission is the **MCP connector** type.